**Q: My director thinks that going AI-native means Claude owns the decisions and we're off the hook if something goes wrong. Is that how it works?**

No. In the AI-native software development lifecycle (SDLC) supported by Claude, humans remain accountable for every decision that requires judgment. Claude Academy's playbook does shift a lot of work to AI: Claude synthesizes pain points during planning, AI generates tests and code, agents perform layers of review before deployment, and agents monitor live deployments. Accountability for judgment calls is not part of that shift. It stays with people across the lifecycle. Some hands-on work also stays human, since review of regulated and critical code is reserved for human reviewers in the Deploy stage.